**Question (experienced):** An ID-only input doesn't suit our `send_webhook` tool, and we want Claude to pass the URL. Any alternative? Claude Messages API with async tools, where slow calls return `status: "running"` and finish later.

**Answer:** Yes: check the value against a list that your application keeps. For a payee, address or URL in a risky step, there are two safe patterns. The tool takes an ID and your code looks the value up, or your code compares the value with your list. In Python:

```python
def send_webhook(url):
    if url not in ALLOWED_URLS:
        return "failed", "URL is not on the allowed list."
    return post_event(url)
```

`ALLOWED_URLS` and `post_event` are your own, and `"failed"` becomes the `status` of the `tool_result`. Avoid using such a value straight from Claude's call.